Context comes before new results when a round of `/math-proof:siege` is planned: the judge sub-agent takes in the problem, its notes, the summary, the ledger of claims and the index, and only afterwards turns to the files that the last round's workers produced. No file is skimmed or read twice, since the instruction is "each file once, in full". That ordering is written into the plan brief of the siege skill in the math-proof plugin.